**A colleague's checklist for our Keycloak realm mentions `platform_test`. Is that a claim that self-hosted Claude Managed Agents grants carry?**

Grants lack it, and that is why it's useful. The realm requires the claim `platform`, which only grants carry, through a client profile whose `jwt-claim-enforcer` executor limits it to `managed_agents`. This stands in for the `typ` check that Keycloak doesn't make.

To test it, replace the executor's claim name with one that grants lack, such as `platform_test`, and have the test agent call a tool. The session's deployment log must have an `answer` of `invalid_request`. Change the name back to `platform`, and the same call must work. Use a new session and a vault credential with every scope for each call.